**Q: Still learning valuation here. Why does the S&P Global plugin's earnings preview bring in competitors instead of just reporting the company's own P/E?**

A multiple says little in isolation. The earnings-preview-single skill, part of the S&P Global plugin in Anthropic's financial-services repository, tells Claude to frame valuation relative to peers, meaning the company's competitors. P/E is the price-to-earnings ratio, share price divided by earnings per share. The skill states its reasoning this way: "A 25x P/E means nothing without knowing peers trade at 20x or 35x." The same 25x sits above a peer group at 20x and below one at 35x, so the report needs the competitor figures to interpret it.